Fans using a stadium app usually get seating and transit answers at once, but a handful wait far longer than everyone else. The developer is torn between cutting off slow Claude API tasks and firing off duplicates.

The cause decides, so the first step is finding out why the slow tasks are slow. If identical work is sometimes slow by chance, that is variance, and hedged requests fit: a second attempt for a task that reaches a deadline. A hedge adds that second attempt's cost for each task that reaches the deadline. If the slow tasks are doing long work, such as an agent that keeps searching, limits and signals fit. A stop that fires costs an answer, and a count on recorded runs shows how often a limit would fire. Stalls are a third cause, met with retry settings, rate-limit headroom and compaction off the user's path.